`image_tag` is the variable an operator bumps to ship a new gateway version or a `gateway.yaml` edit with the Claude apps gateway AWS Terraform module (anthropics/claude-code). Terraform does not build the container image, so the docker build and push must first be rerun under a new tag; a config edit reaches the container only through that rebuilt image. Rotating only secrets is different: the service rolls without a rebuild, since the task definition stamps a hash of the managed secret values.